**Q: My WordPress blog gets a decent number of readers, but hardly anyone joins my list. I'm new to all this. Is there a Claude plugin skill that helps with getting readers to sign up?**

Look at `wordpress-blog-traffic-lead-capture`, a skill in the WordPress Lead Generation & CRO - Automations.app plugin in the Claude marketplace. Its listed purpose is to convert WordPress blog traffic into relevant opt-ins, meaning readers who choose to sign up.

The skill works with four devices: a URL-specific lead magnet (an offer matched to one particular page), an inline signup form, a contextual call to action, or an exit-intent popup (one shown as a reader is about to leave). It also compares offers and placements, so both what you offer and where it appears are considered.